**Q: When HubSpot's Daniel Jacobson drafts memos in Claude Cowork, doesn't he have to explain his writing style all over again each time?**

He doesn't. Jacobson, Director of Product Management for Developer Products at HubSpot, wrote a memo-writer skill that captures his voice and decision frameworks, so he doesn't have to re-prompt them every time. Most of his first-draft work in Claude Cowork is strategy memos and decision docs. The input he supplies is usually a short brief plus pointers, such as a Slack thread or a meeting transcript. He also said Cowork pulls in context from connectors, its links to other tools, without his having to paste it.